`ModelPreferences`, the object in which an MCP server states which kind of model it would like for a `sampling/createMessage` request, is always advisory. The client MAY ignore it. Interpreting the preferences, and balancing them against other considerations, is also left to the client. These rules come from Model Context Protocol version 2026-07-28, which deprecates the type under SEP-2577.